After pasting a file of public keys into the login server, an engineer at a 3D printing service crosses "keys" off his list. He is only half done.

The file is the key set of a self-hosted Claude Managed Agents deployment, which signs workload authorization grants for its agents, and Keycloak needs it in two places:

1. **The identity provider.** The deployment is added as a **JWT Authorization Grant** identity provider with its issuer URL. **Use JWKS URL** is turned off, and the key set is pasted into **Validating public key**.
2. **The deployment's client.** On its **Keys** tab, the same set is imported as a **JSON Web Key Set**.

When the deployment gets a new key set, he replaces it at once in both places. He then clicks **Save** on the client's **Settings** tab, because otherwise a removed key can keep working.